# Honored, ignored, rejected: three outcomes for a Chat Completions field

A request sent to Claude through Anthropic's OpenAI SDK compatibility layer (the Chat Completions interface to the Claude API, intended mainly for testing and comparing models) carries fields that were designed for OpenAI. Sorting them by outcome makes the layer's behavior predictable.

**Honored.** Both output limits, `max_tokens` and `max_completion_tokens`, are fully supported. So are `stream`, `stream_options` and `parallel_tool_calls`. The `model` field expects a Claude model name such as `claude-opus-5-6`. With `stop`, any sequence works provided that it is not whitespace.

**Ignored.** Fourteen simple fields have no effect:

- Token probabilities: `logprobs`, `top_logprobs`, `logit_bias`
- Penalties and seeding: `presence_penalty`, `frequency_penalty`, `seed`
- Bookkeeping: `metadata`, `store`, `user`, `service_tier`
- Output form: `audio`, `modalities`, `prediction`
- Reasoning: `reasoning_effort`

These deserve attention because a successful response does not show that the setting was dropped.

**Rejected.** The field `n`, which asks for several completions, has one legal value. Anything other than 1 produces a 400 error.

The `temperature` field shows that the outcome can depend on both the value and the model. Its range is 0 through 1, endpoints included. A value above 1, such as 1.4, is not refused; the layer caps it at 1. On Claude 4.7 and later models and on Claude Mythos Preview, however, every value under 1 returns a 400 error. A request with `temperature` at 0.2 fails on Claude Opus 5.6, and the fix on those models is to leave the field out.